AlphaFold2-multimer is not an independent check on BindCraft designs, because BindCraft optimises each design against it. The same holds for ESMFold2 with designs from the ESM cookbook recipe and for Boltz-2 with designs from mosaic. In each pair the structure predictor has become part of the generator's objective. The remedy is to reserve another predictor for the final pass, step 6. This warning appears under backbone generation in the step catalogue of binder-gauntlet (anthropics/life-sciences).